**A backup script that guards against the wrong risk**

Worried that an agent's work would vanish when a run ends, the author of a chess-coaching app wrote a script that copies every exchange to disk as it arrives, just to review the agent's game analysis later.

In Claude Managed Agents (beta), sessions are stateful resources, and their transcripts persist until you delete them. The record of a coaching session does not go away when the run ends. The task that falls to the developer is the opposite one: deleting sessions' transcripts once they are no longer wanted.

A related condition applies to data handling. Claude Managed Agents is not eligible for zero data retention (ZDR). The one exception is self-hosted Managed Agents under Legacy ZDR.